Changing `max_list_cost` on a budgeted Claude Managed Agents session works upward or downward, provided the new cap is strictly greater than the list cost (spend at public list rates) consumed so far. Otherwise the API returns a 400: `budget.max_list_cost must be greater than the session's consumed list cost`. At a pause, consumption usually sits a fraction past the old cap, so the new value should be based on the session's reported `usage.list_cost` and not on the old `max_list_cost`.